The monthly figures of 28.6B input tokens and 1.5B output tokens underlie Anthropic's sample cost calculation for moderating text with Claude. The input number comes from dividing 100B characters by 3.5 characters per token, where the 100B is 1 billion social media posts times 100 characters apiece. The output number counts only flagged posts: 3% of the billion, at 50 tokens each. Together these assumptions define the workload in the content moderation cost estimate.